**Claude Models on Google Cloud (Anthropic managed): picked my bucket for Sealed Safety Data, save fails. Why?**

Check the second storage setting. On Claude Models on Google Cloud (Anthropic managed), a workspace using Enterprise Frontier Safeguards (beta) won't save in the Claude Console unless a bucket is also selected under **Safety Case and Transcript storage**. That setting names the bucket for Transcripts and Safety Cases, the unsealed data your team can read. You may choose the same Cloud Storage bucket that you picked under **Sealed Safety Data storage**. Select it there on the Data retention page and save again.

If the page has no **Safety Case and Transcript storage** setting at all, contact your Anthropic account team before you save.